On a Friday, an engineer at a bicycle-rental company asks the organization's Owner for the credential that lets her deployment register its certificate authority (CA). She won't install until Tuesday, when claude.ai is to start reaching the fleet-status MCP server.

This credential is the setup token of a Claude Enterprise MCP tunnel, used with the tunnel certificate API, which is in beta. The Owner clicks **Create setup token** under **Setup tokens** and enters a name. It expires after 1 day unless 7 days is selected under **Expires in**, so the default would lapse before Tuesday. The Owner either picks 7 days or waits until install day.

The token is shown once, and whoever holds it can add or revoke a CA on the tunnel. An engineer who uses her own certificates needs no setup token.